Cowork (local mode) tasks, which come from local Cowork sessions in Claude Desktop, can be permanently deleted by members' computers after the HIPAA configuration is applied to a Claude Enterprise organization. Deletion affects tasks that have been inactive for 30 days, or for the cleanup period the administrator sets. Administrators should ask members to back up local work before the Primary Owner applies the configuration.